A release freeze is in force at a company that makes a karaoke-lyrics search app, so no file may change this week. The developer still wants a list of what the switch to Claude Sonnet 5.6 would break, and searching the code by hand is slow.

Claude can produce that list without touching the project. This prompt asks for the breakage check and rules out edits:

```text
/claude-api list what breaks moving to claude-sonnet-5-6. Don’t edit code.
```

When the freeze ends, a second prompt has Claude migrate the existing project:

```text
/claude-api migrate this project to claude-sonnet-5-6
```

Both prompts begin with `/claude-api` and name the target by its Claude API model ID, `claude-sonnet-5-6`.